**Incident notes: three surprises in a Claude Managed Agents deployment**

A team that runs Claude Managed Agents sessions with API tracing (OpenTelemetry spans exported by the Claude API) reviewed three events from mid-December 2026.

**The compaction panel lost its numbers.** The dashboard read each compaction's model and token usage from the `anthropic.compaction` span. On December 16, 2026, API tracing began covering compactions in Managed Agents sessions, and those values moved to the spans for the compaction's model requests. *Fix:* the team rewrote the queries to read the model request spans. While doing so, it noted a related addition from the same day: the advisor tool's calls to its model became traced, and each call has an `anthropic.model_request` span that carries the advisor's model and token usage.

**New spans named MCP operations.** Entries for `initialize`, `tools/list`, and `tools/call` appeared in the traces. They came from a December 15, 2026 change that extended API tracing to the requests and notifications that the API sends to MCP (Model Context Protocol) servers. Each one has an MCP client span, both in Managed Agents sessions and on the Messages API. *Action:* none was required. The team noted that the `traceparent` its MCP server receives references that client span.

**One sandbox's API calls failed while another's succeeded.** Both were cloud sandboxes with `limited` network access, and both called the Claude API with a key that belonged to a different organization. On December 15, 2026, the Claude API started to reject more calls from such sandboxes, and calls made with another organization's API key or token were among them. The errors reach sandboxes in stages, which explained the mismatch. *Fix:* the team listed these calls in every `limited` sandbox, including the ones that had not failed yet, and planned to move them.